**Q: In Zoom Phone, what's the API difference between account settings and account policies?**

They live on different paths, though both belong to the Settings tag of the Zoom Phone API and both are read with GET and updated with PATCH. The partner-built Zoom plugin for Claude lists them as:

```
GET   /phone/settings                phoneSetting
PATCH /phone/settings                updatePhoneSettings
GET   /phone/policies/{policyType}   GetAccountPolicyDetails
PATCH /phone/policies/{policyType}   updateAccountPolicy
```

Phone account settings use the fixed path `/phone/settings`, with no path parameter. Account policies are addressed per policy type, so each request names a `policyType` in the URL: `GetAccountPolicyDetails` returns the account policy details, and `updateAccountPolicy` updates the policy.